**Q: We barely filled in the risk calibration in our litigation-legal config. I assume `/matter-intake` will still give us precise ratings by filling the gaps itself?**

No, the skill instructs Claude not to do that. Risk triage in `/matter-intake`, part of the litigation-legal plugin in anthropics/claude-for-legal, depends on the house calibration (the severity and likelihood bands) kept in `~/.claude/plugins/config/claude-for-legal/litigation-legal/CLAUDE.md`. For the case where that calibration is thin, the skill's wording is: "don't fake precision. Use the user's gut and note the thinness." The ratings then rest on your own judgment of the matter, and a note states that the calibration behind them was thin.